**Per-file methods on `client.files`**

`client.files` in the Claude Python SDK includes two Files API methods that act on one file, identified by the `file_id` returned at upload. `retrieve_metadata` returns information about that specific file. `delete` removes the file from your workspace, and deleted files cannot be recovered.

```python
client = anthropic.Anthropic()

file = client.files.retrieve_metadata(file_id)
print(file)

client.files.delete(file_id)
```